A Windows systems administrator has been handed an updated cleanup script for the claude-for-msft-365-install plugin and wants to learn whether PowerShell can even read the file before testing what it does.

The plugin's `verify` skill gives a parse check for exactly this, to be run on a real Windows host under Windows PowerShell 5.1, ahead of any behavioural checks:

```powershell
$e = $null
[System.Management.Automation.PSParser]::Tokenize(
  (Get-Content -Raw .\clear-addin-cache.ps1), [ref]$e) | Out-Null
if ($e.Count) { $e | ForEach-Object { $_.Message } } else { 'parse ok' }
```

The snippet reads `clear-addin-cache.ps1` as raw text and passes it to `Tokenize`, which collects errors in `$e`. When `$e.Count` is non-zero, each error message is printed; otherwise the output is `parse ok`. The skill puts this step first because a file can be fine on macOS yet fail to parse on Windows.